A weather-modeling group runs its forecast-summary agent on the lab's own compute cluster. One session produces nothing for an hour. It reports that it is waiting for action, but its events contain no error to investigate.

This matches a specific failure in Claude Managed Agents (beta) on a self-hosted environment, where a worker claims work items and runs them. If the worker fails the item it claimed, for instance on a memory-store mount error, the session sits `idle` with `stop_reason: requires_action` and no error event. Sending `user.interrupt` re-queues the work for the next worker claim. In TypeScript:

```ts
await client.beta.sessions.events.send(sessionId, {
  events: [{ type: 'user.interrupt' }],
});
```

Treat this as the exception. Against a session that is already `idle`, an interrupt is normally a no-op.